**Java and Kotlin diagnostics for Claude in Claude Code**

To let Claude see errors after it edits Kotlin files in a Claude Code terminal session, install the `kotlin-lsp` language server binary from JetBrains' Homebrew tap, then the code intelligence plugin of the same name, `kotlin-lsp`. Java files need a different pair: Eclipse JDT.LS supplies the `jdtls` binary, and the plugin to install after it is `jdtls-lsp`.